**If I set a $2,000 monthly spend limit on Claude Platform on AWS, is $2,000 the most we can be charged?**

Not strictly. Spend figures on Claude Platform on AWS can lag recent usage by about 2 hours, so traffic may continue past $2,000 before requests begin to fail. You are billed for that overshoot. The same delay affects your usage tier's monthly spend cap, not only limits you set yourself.

Note too that spend is calculated at list prices, so the $2,000 is compared with list-price usage. If that figure is a hard ceiling for you, set the limit low enough to absorb about two hours of your heaviest traffic.